Preparing show notes for an astronomy podcast currently takes three steps: a scraper gathers headlines, a script pastes them into a prompt, and the producer adds links by hand.

Claude's web search tool reduces this to one Messages API request. It is a server tool, so Anthropic runs it: Claude searches on Anthropic's infrastructure and returns cited results in the same response. With the Python SDK and `claude-opus-5-6`:

```python
client = anthropic.Anthropic()
response = client.messages.create(
    model="claude-opus-5-6",
    max_tokens=4096,
    tools=[{"type": "web_search_20260209", "name": "web_search"}],
    messages=[{"role": "user", "content": "What is the latest on the Mars rover?"}],
)
print(response.content)
```

The entry in `tools` consists of the versioned type `web_search_20260209` and the name `web_search`. Because no client tool is involved in this request, the producer's script has nothing to execute and no `tool_result` to send back.